# How to protect your default branch so Code Review honors REVIEW.md

Claude Code's Code Review service reads review-only instructions from a file named `REVIEW.md` at the repository root. How much of your setup it applies depends on branch protection.

1. **Write the root file.** For example:

   ```markdown
   # Review instructions

   Report at most five Nits per review.

   Treat any change under `migrations/` as Important.
   ```

2. **Merge it into the default branch.** The recommended arrangement is to keep `REVIEW.md` there and to protect that branch.

3. **Choose a kind of protection.** The default branch counts as protected with either a classic branch protection rule or a ruleset. Every other branch counts only with a ruleset.

4. **If you use a ruleset, turn on a qualifying rule.** One of these two is enough:
   * **Restrict updates**
   * **Require a pull request before merging**, set to one or more required approvals. When this rule covers a branch other than the default, it must also dismiss approvals on a new push or require approval of the last push.

Once the default branch is protected, a pull request that targets it is reviewed with the default branch's copy. The same holds for a pull request aimed at a branch that no ruleset protects. In both cases the review reads the root file, the files it includes through `@` lines, and most subdirectory `REVIEW.md` files. Files in or below directories with certain names, such as `tests` or `fixtures`, are skipped.

Reading from a protected default branch also means that the review honors three kinds of instruction in the root file: lowering the severity of a finding, excluding paths, files, or classes of issue, and putting a cap on nit comments.